**My understanding is that Zoom's Team Chat API is typically used for DMs and thread replies as well as channel posts. Have I got that right?**

Yes. The Zoom plugin, a partner-built Claude plugin in Anthropic's knowledge-work-plugins repository, has an API reference in its team-chat skill that names three typical needs for the user-level Zoom Team Chat API. The first is listing channels. The second is posting to a channel or to a direct message (DM). The third is thread replies.

The only Team Chat API endpoint that this reference spells out is the one for sending a message, `POST /v2/chat/users/me/messages`. The three needs appear as a plain list without endpoints of their own, and the file directs readers to Zoom's official REST reference for the authoritative schema.